Two services at a car-rental chatbot company manage Claude workspaces through the Admin API, one written in Java and one in C#. A workspace request touching customer-owned storage for Enterprise Frontier Safeguards (beta) came back saying only some of its changes might have been saved, and the message asked for `safeguards_storage` to be set to `none` first. Neither developer could find a field with that exact spelling in their code.

The name depends on the language:

- Java and PHP: `safeguardsStorage`
- C# and Go: `SafeguardsStorage`

The recovery is the same in every language. Because the message asks for it, set that field to `none` first. After that, send the original request again, unchanged. Changes that went through the first time aren't repeated.